**Catalyst by Zoho: The Platform and Its Plugin in the Claude Marketplace**

Catalyst by Zoho appears in the Claude marketplace as a plugin that can be added to Claude. Its listing carries the tagline "Build, deploy and host apps." The same name covers two things that are worth keeping apart: the development platform, and the plugin that gives developers access to that platform's services.

The listing describes the platform as a full-stack development platform and names four kinds of software that can be built with it. These are web applications, APIs, automation workflows, and AI-powered software.

The plugin is described in terms of the work that it eases. According to the listing, it makes five kinds of activity easier:

1. Creating backends.
2. Managing databases and storage.
3. Deploying applications.
4. Automating tasks.
5. Integrating with Zoho and with external services.

The listing attaches one phrase to all five activities: they can be done "without switching between multiple tools."

Parts of the tagline line up with the longer description. The word "build" matches the account of a platform for building web applications, APIs, automation workflows, and AI-powered software. The word "deploy" matches deploying applications, which is one of the five activities that the plugin is said to make easier. These descriptions of the platform and the plugin are the claims of the Catalyst by Zoho marketplace listing.